**Who is Audience Strategies, and what does it have to do with Claude?**

Audience Strategies is a small company based in Europe that works in the entertainment industry, and it is a customer of Anthropic's Claude Enterprise product. It partners with the Night Time Industries Association (NTIA) to produce the annual "State of Electronic Music" report. That report documents the cultural and economic impact of the UK's electronic music sector, valued at £2.4 billion, and it is written for policymakers. Anthropic published a customer case study on the company that describes how it integrated Claude into the research and writing workflow behind the report.